**From staging to tool result in an MCP upload**

Once the checks on Claude's second call pass, an MCP connector's tool may run only after the checked file has been copied out of its staging location. That copy is called finalizing the file. When it fails, the tool stays unexecuted and the server answers with `isError: true`. The bytes in staging remain until the upload's `requestState` string reaches its expiry. This sequence closes an upload in the experimental MCP extension `io.modelcontextprotocol/files`.